**Q: I marked my in-process MCP tool `permission_policy: "always_allow"` so that it would skip approval, but it made no difference. Isn't that the way to pre-approve it?**

It isn't. The `McpServerToolPolicy` type in the TypeScript Agent SDK lists `"always_allow"` as a possible value, but an in-process server (one created with `createSdkMcpServer()`) ignores it. Pre-approval comes from the `allowedTools` option instead. For a server registered as `records`, a wildcard entry pre-approves all of its tools:

```typescript
options: {
  allowedTools: ["mcp__records__*"]
}
```

The policy list, which requires Agent SDK v0.3.301 or later and Claude Code v2.1.301 or later, is for tightening access: `always_ask` requires approval even when an `allowedTools` entry covers the tool, and `always_deny` blocks Claude's calls to it.